`mcp_servers` can be cleared for one Claude Managed Agents session through `agent_with_overrides` (the per-session override object), provided that no tool entry still points at the agent's servers. If the effective `tools` keeps an `mcp_toolset` referencing one of them, the request returns 400. The fix is to override `tools` in the same request without those entries. In this Python example, `tools_without_mcp` lists every tool the session should keep and has no such `mcp_toolset`:

```python
session = client.beta.sessions.create(
    agent={
        "type": "agent_with_overrides",
        "id": agent.id,
        "tools": tools_without_mcp,
        "mcp_servers": [],
    },
    environment_id=environment_id,
)
```